A physiotherapy clinic manager opens her lead list and finds names in order but no numbers beside them, only the label "ordered by CRM signal". She wonders whether something failed.

The missing column is intended. In Anthropic's Small Business plugin, the lead-triage skill switches to a fallback ladder when HubSpot leads score almost identically, with less than 10 points between top and bottom. The ladder sorts by CRM fields such as `hs_lead_status`, `hs_buying_role` and `createdate`. The skill's instruction to Claude is "Never present ladder order as a score." Claude is to label the list "ordered by CRM signal" and drop the numeric score column entirely. The stated reason is that the owner should not be reading precision that does not exist.